Sprint sections and the Backlog section make up the body of the backlog view in the Canopy build plan, a specification for a JIRA-like app in Anthropic's archived repository anthropics/riv2025-long-horizon-coding-agent-demo. Active and future sprints sit at the top as collapsible sections. Each shows the sprint name (editable inline), the date range, story points as "X of Y" completed, an issue count, and "Start Sprint" / "Complete Sprint" actions. The Backlog section holds all unscheduled issues, which users drag up or down to prioritize, or into a sprint section to plan.